**A blocked email's subject turns up in a Claude search**

Seeing the subject, sender, recipients, and date of a blocked email in Claude's search results, or the name of a blocked file, can mean Microsoft's search index doesn't hold the item's label yet. A whole-mailbox search has a further gap, as labeled messages kept in Sent Items and Drafts might show up in it. Both are limits of sensitivity label blocking, the Enterprise plan beta in which an organization lists Microsoft Purview labels that Claude's Microsoft 365 connector should not work with.